Resolution support for computer use on Claude Opus 4.8 covers a range of image sizes rather than one fixed size. Computer use is the Claude Platform capability in which the model operates a computer while working from screenshots. Those screenshots can be sent at different resolutions, and the capability works across them until the ceiling of 2576px / 3.75MP. A developer is free to pick any size within that bound to suit the workload.